**I'm the Primary Owner of our Claude Enterprise org, not an engineer. I was sent a tunnel connector URL for an MCP server. Where do I click, and should the "Tunnel OAuth configuration" option be on?**

For the standard setup, leave it off. Besides the URL, get the authentication settings to choose and any OAuth client ID from your engineer. Then:

1. In claude.ai, open **Organization settings > Connectors** and click **Add** or **Add connector**.
2. Select the custom connector option, and pick **Web** if asked for a type.
3. Enter the URL, check or enter the name, and choose the authentication settings.
4. Click **Add**.

A test tool call confirms that the route works. Different steps can apply if the OAuth authorization server is internal or its source-IP allowlist blocks Anthropic, so ask about that first.